Agents at a real-estate brokerage use a Claude connector to look up listings. The IT lead has a replacement backend link running and expects everyone to switch over silently, but members are still hitting the old address.

Replacing an MCP tunnel marked "This is a beta tunnel" in Claude Enterprise creates a new domain, and every connector gets a new URL as a result. Moving people takes three steps. First, an Owner adds each new connector that wasn't already added during setup, while the old connectors remain. Second, the IT lead asks members to connect again, this time to the new connectors. Third, once members have connected, an Owner opens **Organization settings > Connectors** and removes each custom connector that points at the old domain.